**I saw something called NVIDIA Skills in the Claude marketplace. Is that actually from NVIDIA, and what is it for?**

Yes, NVIDIA is the listed maker. NVIDIA Skills is a plugin in the Claude marketplace, found at claude.com/marketplace/plugins/nvidia-skills, and its listing credits it as "Made by NVIDIA". The listing describes the plugin as "NVIDIA agent skills for accelerated-computing workflows", so what it supplies is a set of NVIDIA's agent skills aimed at accelerated-computing work. According to the same description, the first area these skills cover is vehicle-routing optimization with cuOpt, done through the cuOpt Python API.